**Q: To get one design into several social sizes with the Orshot connector, Claude has to make a separate request per format, correct? And what about personalized copies?**

Separate requests aren't needed. The Orshot connector for Claude has a feature called Smart Resize, which resizes one design to every social format in a single call. Personalized copies are handled by a different capability, batch rendering, which produces many variations of a template with different data in each. The example in Orshot's listing is certificates for a list of names. The two features address different kinds of repetition: Smart Resize changes the format of one design, while batch rendering changes the data across personalized variations.